**Our GitHub admin suspended the app installation last week. Does Claude Tag still treat that org as connected, since the app was never removed?**

It doesn't. For Claude Tag Bundles, a suspended installation doesn't count as a connected GitHub organization, and neither does a personal account.

What does count depends on the host. On github.com, two things must hold: Claude's GitHub App is installed in the organization, and the organization is connected in claude.ai. On a GitHub Enterprise host that's set up in claude.ai, the organization needs that host's GitHub App installed. Being connected also doesn't open every repository: on either host, the GitHub App reaches the repositories that its installation covers. These conditions apply in the Claude Tag API, a beta offered only to Claude Enterprise organizations.